**Is there some separate summarization service I should be calling so Claude's thinking survives a long chat, or does it depend on the cloud?**

It's the Messages API on every platform. Compaction and preserved thinking, where the API summarizes older messages and thinking in the turns you keep can remain valid, is listed under no other API. Its status is Beta across the board: the Claude API, Claude Models on Google Cloud (Google managed), Microsoft Foundry (hosted on Anthropic or on Azure), Amazon Bedrock and Claude Platform on AWS. What changes between platforms is which models are supported. In the Python SDK, you request the summary from `client.beta.messages.create` by passing `compaction={"type": "summarize"}` and `betas=["compact-2026-09-04"]` with a supported model such as `claude-fable-5-1`.